**How to connect a Claude Managed Agents agent to internal systems**

An internal system with no public route can be reached in two ways in Claude Managed Agents (beta). The right one depends on which side makes the connection.

**Step 1: Sort targets by the tool that touches them.** List those the agent reaches through bash, file tools or custom tools, and separately those behind an MCP server.

**Step 2: For the first list, use a self-hosted sandbox.** You run a worker, a program that executes the agent's bash and file tools, and any custom tools it serves, inside your network. Reaching non-routable services is one of three reasons to self-host. The others are data that can't leave your network and tools that must run on hosts you configure, log and audit under your organization's compliance and audit controls. Tool output returned to the model still goes to the Managed Agents service.

**Step 3: For the second list, request an MCP tunnel.** Anthropic connects to MCP servers, so a worker next to your ticket system's private MCP server doesn't expose it. Tunnels work with a cloud environment or a self-hosted sandbox. They are a research preview that requires an access request, on the Claude API only.

**Step 4: Treat web tools separately.** Web search and web fetch execute on Anthropic's side, never in the sandbox.

**Step 5: Assign the duties.** Self-hosting puts your network policy in charge of reach. You own the worker hosts, their hardening and network limits, the sandbox lifecycle, file and GitHub repository mounting, and the worker's environment key. On Claude Platform on AWS and Claude Models on Google Cloud (Anthropic managed), platform credentials replace that key.